**As an admin, I assumed I could move everyone's history from Claude Enterprise to Claude Desktop on our cloud provider in one bulk job. Is that how it goes?**

It isn't. A move from Claude Enterprise to Claude Desktop on 3P (Claude Desktop running on a third-party provider such as Amazon Bedrock) has two parts, and only the first is done centrally. Your organization deploys Claude Desktop on 3P. After that, each user copies their own history into it by running a one-time import on their own computer. The import brings over that user's chats and projects, but uploaded files don't come with it.